**Q: It has "AWS" in the name, so I assumed Claude Platform on AWS keeps AWS as the only data processor for Claude Desktop. Right?**

No, that assumption is wrong. When Claude Desktop on 3P connects to Claude Platform on AWS, your users' conversations go to Anthropic, and Anthropic's Commercial Terms of Service govern them. The service is the Claude API, run by Anthropic and billed to your AWS account. If you need AWS to be the sole data processor, deploy Claude Desktop on 3P with Amazon Bedrock instead. There is also a third case: an organization that purchases the Claude API directly from Anthropic should follow the Claude API deployment for Claude Desktop on 3P.